**Should my release gate accept only `pass`?** *My script for the Claude Plugins API halts on every content scan result except `pass`, including `warn`. A colleague thinks that's too strict. What actually counts as blocked?*

Both `pass` and `warn` let a plugin version go ahead, so `warn` doesn't belong on your blocked list. Handle these as the scan blocking the version:

- `completed` with `fail` or with `unknown`
- `errored`
- still `processing` at a time limit that you set yourself, such as 15 minutes

A blocking result may not be the last word. If a later read of the version shows a different result, act on that one instead. All of this applies unless you know that content scanning is off, in which case a scan normally blocks nothing.